Explicit scope is the remedy when Claude Opus 4.8 applies an instruction only to the item it was written for. The model reads prompts literally, particularly at lower levels of the effort parameter (the setting that trades capability for speed and cost), and it does not silently generalize from one item to another. Say how far the instruction reaches:

```text
Apply this formatting to every section, not just the first one
```